# MCP Interceptors working group

Interceptors is a Model Context Protocol (MCP) working group focused on standardizing how context operations are intercepted, validated, and transformed. It has five leads: Sambhav Kothari (GitHub `sambhav`), Peder Holdgaard Pedersen (`PederHP`), Kurt Degiorgio (`degiorgio`), Uk-Jae Jeong (`jeongukjae`), and Ola Hungerford (`olaservo`). No Discord channel is listed for Interceptors yet.